Teammates following a coding session's progress on a shared page see each change as soon as it is published, because the open page refreshes in place. According to Anthropic's announcement of June 18, 2026, this is what happens whenever Claude Code updates an artifact, its name for a live, shareable web page built from the session's work.